**Turn-scoped system messages in the Claude Messages API**

A mid-conversation system message is an entry with `role: "system"` placed inside the `messages` array. Some instructions of this kind matter for only one reply. A turn-scoped system message serves that case: the model receives it for one turn, after which it remains in the conversation history without costing tokens.

The behavior is controlled by the message's `clear_at` field, which accepts exactly two values. To describe them, the term *render* is useful: a message renders when the model receives its text.

| `clear_at` | Behavior |
|---|---|
| `"never"` (default) | Renders at its position on every request that includes the message |
| `"next_user_message"` | Renders only while no `role: "user"` message follows it in `messages` |

The second value is what makes a message turn-scoped. The definition of a user message here is broad: one that holds nothing but `tool_result` blocks counts, so delivering tool output to Claude ends the scope just as a typed question would.

As soon as a later user message exists, the turn-scoped message is *cleared*. Clearing does not remove it from the array. The entry stays where it was, renders nothing, and adds no input tokens, both on that request and on all subsequent ones.

The feature is in beta and needs the `mid-conversation-system-clear-at-2026-08-21` beta header. It is available on the same models and platforms as other mid-conversation system messages. Those models include Claude Opus 5.6, Claude Sonnet 5.6 and Claude Haiku 5.5, and the platforms include the Claude API, Amazon Bedrock and Microsoft Foundry.